**Every `ant` example my team shares starts with `beta:`. Should I write `beta:models` and `beta:messages` too?**

No. In the Anthropic CLI, the `beta:` prefix is for beta resources such as agents, sessions, environments, deployments, vaults and memory stores. Non-beta resources are named directly. Listing models and sending a message to Claude look like this:

```sh
ant models list
ant messages create --model claude-opus-5-6 --max-tokens 1024 --message '{role: user, content: "Hello"}'
```

The `--message` value uses relaxed YAML with unquoted keys, and strict JSON is accepted as well. At a terminal, `ant models list` with no `--format` opens the interactive `explore` view, so add `--format json` if you want the models printed as text.